An architecture firm uses a specification-drafting tool and wants the tool's Claude usage charged to the firm. The developer's first mockup has a text box where an office manager types the name of the organization that should pay.

Linked billing, part of the Claude Platform OAuth beta, handles that choice on its approval page. In Linked billing, a customer approves your app once, and your back end can then bill Claude API requests to that customer's Claude organization. On the approval page, the customer signs in to Claude if needed, selects the organization to link, and approves. The selected organization is the one that pays.

The page lists only the organizations of the Claude account that is signed in, so the office manager has to use an account that belongs to the firm's organization. Behavior can change during the beta, and the service might not be suitable for production use.